Viktor's team wants Claude to push a branch and open a pull request at the end of each task. Their runners don't use Anthropic-managed git, the git access that claude.ai sets up, and right now neither step works.

Behind the self-hosted Agent Proxy (public beta), Viktor creates a GitHub token without admin rights and adds two credentials to a bundle that applies to those Claude Code sessions:

| Purpose | Type | Host | Details |
| :- | :- | :- | :- |
| REST API calls | Bearer | `api.github.com` | Claude can call the API with `curl` |
| Branch pushes | Basic | `github.com` | Username `x-access-token`, token as password |

If he restricts the credentials' methods, `GET` and `POST` must stay allowed. The `gh pr` commands will still fail, since they call GitHub's GraphQL API, which the proxy doesn't carry.